Residents served by a water utility can submit their own meter readings by photographing the dial. The utility's integration reaches Claude through Amazon Bedrock (bedrock-runtime), and the developer's upload handler checks only the size of the raw file from the phone, letting through anything just under 5 MB.

That check measures the wrong thing. On Amazon Bedrock (bedrock-runtime), vision (Claude's image input) is available through the Messages API for all models, and the per-image limit of 5 MB applies to the base64-encoded image. The handler should encode the photo first and then test the encoded size. Base64 is also the only image source accepted there, so each `image` content block embeds its data instead of using a `url` or a `file_id`. A lower total request size applies as well, which matters if several meter photos travel together. Pre-resizing or cropping to the dial helps keep requests small.